**When nothing happened during a browser action, I serialize `"state_changes": []`. Harmless default, right?**

That empty array gets the request rejected. In the browser use tool (`browser_toolset_20260801` on the Claude API), `state_changes` is the event list inside a `browser_state` block. You express "nothing to report" by omitting that field or the whole block, never by an empty value.

The API also returns `invalid_request_error` for a `tab_opened` whose `tab_id` isn't in `tabs`, for two state changes in one block with the same `download_id`, and for a field that the entry's `type` doesn't declare. So a download that starts and finishes in one call reports only `download_completed`. Omitting the block is not an option on successful `new_tab`, `switch_tab`, `close_tab` or `list_tabs` results, which require it; drop only the field there, except on `new_tab`, which needs its `tab_opened`.